**Keeping a slow PowerShell parser and its retry from running together**

If Claude Code's PowerShell parser is slow, a retry can start while the first attempt is still going. Anyone who wants the slow parser ended first, so that the two do not overlap, can set `CLAUDE_CODE_DISABLE_POWERSHELL_PARSER_OVERLAP=1`. Claude Code gained this switch in its November 30, 2026 release, numbered 2.1.333.